A market-research company has Anthropic write certain data to a cloud bucket that the company owns. An engineer wants an automatic notice when the bucket has a problem, in place of her weekly manual look.

Organization webhooks, in beta on the Claude API, include two events for customer-owned storage. The Admin API calls such a bucket External Storage, which gives the events their prefix. `external_storage.failed` is sent when a bucket fails Anthropic's daily check. `external_storage.recovered` is sent when, after `external_storage.failed`, the bucket passes a check again.

She adds both to her endpoint's `enabled_events`. Only the daily check starts them, and no test event exists, so she can't trigger one on demand. They apply to buckets that a workspace uses for Sealed Safety Data and to buckets in the `draining` status.